**Getting plugin files to the root of a GitHub repository**

For `.claude-plugin/`, `skills/`, and the rest of a Claude plugin's files to show at the top level of the repository page on github.com, initialize Git inside the plugin folder itself. Create an empty repository first. This example pushes a plugin named `expense-reports` to `example-corp/expense-reports`, a name you replace with your own:

```bash
git init -b main
git add .
git commit -m "Add the expense-reports plugin"
git remote add origin https://github.com/example-corp/expense-reports.git
git push -u origin main
```